**Q: I've run security stacks where each tool knew nothing about what the others saw. Do Doppel's defenses share what they detect, or are they separate silos?**

Doppel's Claude Marketplace listing says they share it. Doppel, a social engineering defense platform powered by Claude, has three defenses named Digital Risk Protection, Email Security, and Human Risk Management, and all three sit on one common layer that Doppel calls the Superintelligence Layer. The listing states the consequence this way: "a threat seen anywhere strengthens defenses everywhere." Doppel's claim is that this sharing breaks the social engineering attack chain before phishing becomes a breach.